# Migration note: when the identity token arrives as an environment variable

A service authenticated to the Claude API with Workload Identity Federation, which exchanges a JWT from an identity provider for a short-lived Anthropic token. Its federation parameters lived in a profile, the named configuration file that the Claude SDK and the `ant` CLI both read, so the team could ship them with the container image and leave the code alone.

On the old platform, the `authentication` block pointed at a file:

```json
"identity_token": {
  "source": "file",
  "path": "/var/run/secrets/anthropic.com/token"
}
```

The new platform injects the JWT as an environment variable. The team removed `identity_token` from `configs/production.json`:

```json
{
  "version": "1.0",
  "authentication": {
    "type": "oidc_federation",
    "federation_rule_id": "fdrl_...",
    "service_account_id": "svac_..."
  },
  "organization_id": "00000000-0000-0000-0000-000000000000",
  "workspace_id": "wrkspc_...",
  "base_url": "https://api.anthropic.com"
}
```

With `authentication.identity_token` absent, the SDK falls back to the environment and reads `ANTHROPIC_IDENTITY_TOKEN_FILE` (a path to the JWT) or `ANTHROPIC_IDENTITY_TOKEN` (the JWT itself). The service sets the second one.

The edited file can still be committed and built into the image. A file under `<config_dir>/configs/` carries only `version`, the `authentication` block, `organization_id`, `workspace_id` and `base_url`, and it is non-secret.

The team kept `"version": "1.0"`, though a hand-authored config may omit it. Without the field, the SDK assumes the current version. When present, it is a top-level string in `major.minor` format, and the credentials file carries the same field.